**Q: I saw something called Felt Maps on the Claude marketplace. What is it?**

Felt Maps is a plugin listed on the Claude marketplace at claude.com/marketplace/plugins/felt-maps. Its purpose is mapping and analyzing geospatial data, and its tagline reads "Map and analyze your geospatial data." The plugin connects Claude to Felt, which the listing describes as "a modern GIS platform for creating, analyzing, and sharing interactive maps." GIS stands for geographic information system. The link between Claude and Felt is the Felt MCP server, which the listing says lets Claude run geospatial analysis end-to-end, including querying connected databases with spatial SQL and sharing maps.